The developer portal at claude.ai/directory/manage shows the current state of each submission to Anthropic's directory, the catalog of plugins and connectors that people browse inside Claude. Review time for a submission isn't fixed, so the portal is where a developer follows progress. The guide "Track your directory submission" explains what each status in the portal means and who acts next.